**`environment_variable` vault credentials**

An `environment_variable` credential in a Claude Managed Agents vault stores a secret under `secret_name`, which is the name of the environment variable. Inside the session's sandbox, that variable holds only an opaque placeholder. The real secret is substituted into the outbound request at egress, meaning as the request leaves the sandbox, and only for the credential's allowed hosts. This credential type is not yet supported on self-hosted sandboxes.